**Finding out why an agent session went quiet**

Priya runs overnight code-maintenance jobs on Managed Agents from a PHP backend. Some mornings a session has stopped with little done, and her script guesses the cause by searching the last message for apologetic phrases. Failures that involve the code repository land in the same pile.

Version 0.53.0 of the Anthropic PHP SDK, released on 2026-09-30, gave her typed signals for both cases. It added a refusal stop reason and `stop_details` to Managed Agents session idle events, the events that report a session becoming idle. It also added repository error types to Managed Agents session errors.

After upgrading to 0.53.0 or later, she checks the stop reason on the idle event for a refusal and reads `stop_details` from the same event. Repository problems she recognizes by the type of the session error, so the text matching can go.